Three tickets reach a logistics firm's IT administrator in one morning. Claude in Word can't reach the shipment-tracking tool, and the users report "Failed to fetch", "Load failed", and "timed out".

The firm runs the Claude for M365 add-ins through an LLM gateway, and the tracking tool is a connector, an MCP server set up by the admin. All three errors mean the browser gave the add-in no response. He checks each of four causes:

- **Blocked host**: the MCP server's host and its authorization server's host must both be on the network allowlist.
- **Missing CORS headers**: the server must meet the add-in's CORS requirements for connectors. CORS is the browser's check on cross-origin requests.
- **`http` address**: the add-in's page uses `https`, so the browser blocks requests to `http` addresses.
- **Slow server**: "timed out" can also mean the server took more than 15 seconds to answer.